# Worked example: lifting "Block auto-updates" in Claude Desktop

A device runs Claude Desktop 7.37095.0 on the Enterprise Admin Console's configuration. Its managed profile, deployed earlier through MDM, still names an inference provider and sets update keys. Because that profile sets keys beyond the app-behavior keys, the update keys come from the console, as do the inference provider, restrictions, telemetry, and the relaunch window and re-check keys. The profile's values, and its bootstrap server's, are ignored even for settings the console leaves unset.

**Monday.** The console's **Block auto-updates** switch is on, and the app downloads that configuration.

**Tuesday, at launch.** Before the new download arrives, the app applies what it kept from Monday, not the profile's values. Since 7.37095.0, the kept data includes **Block auto-updates** when it was on, so updates are blocked from the start.

**Wednesday, at launch.** The device can't reach `api.anthropic.com`. Updates remain blocked, and the app doesn't fall back to the profile's provider or server.

**Thursday afternoon.** The administrator turns the switch off.

**Friday, at launch.** The app downloads a configuration with the switch off. The block ends at this launch or at the next one.

Two variations change the outcome. Had the user signed out on Wednesday, the block would have ended then, because signing out also ends it. Had the switch been off in Monday's download, nothing from the console would have blocked updates on Tuesday before the app downloaded the configuration.